Professional web development traditionally often called for formal training and coding experience. Opening it to new audiences, while also freeing experienced developers to concentrate on more complex and high-value tasks, was the twofold aim of Lazy AI. The company pursued it with a platform that automates code generation and cloud deployment and uses Anthropic's Claude.